# Code review: a workspace cleanup script for service accounts

A teammate submitted this Bash function, which calls the Claude API's Delete Service Account Workspace Member endpoint:

```bash
remove_member() {
  # Put the Admin API key in ANTHROPIC_API_KEY before running.
  # WARNING: never run twice for the same pair.
  curl https://api.anthropic.com/v1/organizations/workspaces/$WORKSPACE_ID/service_accounts/$SERVICE_ACCOUNT_ID \
      -X DELETE \
      -H 'anthropic-version: 2026-10-21' \
      -H "Authorization: Bearer $ANTHROPIC_API_KEY"
  echo "service account is out of the workspace"
}
```

**The curl command is correct.** Both path parameters are in place: `workspace_id`, the ID of the workspace, and `service_account_id`, the ID of the service account. Each is a string. The `anthropic-version` header is optional, and sending it is fine.

**The first comment must change.** The bearer value cannot be an Admin API key, because this endpoint does not accept one. It needs an OAuth access token scoped to `org:admin`. Please tell readers to obtain it with `ant auth login --scope org:admin` or through a workload identity federation rule.

**The warning can be deleted.** Removal is idempotent, meaning that repeating the call is safe. A second run for a membership that is already gone still gets a 200.

**The final `echo` claims too much.** It prints regardless of the outcome, and even a 200 would not justify it in every case. When `WORKSPACE_ID` is the default workspace and the service account's membership there is the implicit one, the DELETE returns 200, does nothing, and the membership stays. A message such as "delete request sent" would be accurate for every workspace the script might target.